**Question: Teaching mechanics with Claude Opus 5.6**

I teach an intro mechanics course and I'm building a study tool on the Claude API. I'd love a moving demonstration of a pulley system. What form would the model's output take, and can it work out how the pieces interact?

**Answer:** The output is code. Claude Opus 5.6 can build 3D scenes, simulations, and animated explainers by writing code, so a pulley demonstration would reach you as a program that your study tool runs. As for the second part, Claude Opus 5.6 can reason about how physical parts fit and work together, which is the kind of thinking involved in relating the rope, wheels, and load. Both are new capabilities of Claude Opus 5.6.